Developers who want a native macOS app to carry Zoom meetings inside it, built on the Zoom Meeting SDK, have a dedicated skill in the partner-built Zoom plugin, a Claude plugin for planning, building and debugging Zoom integrations. That skill is named zoom-meeting-sdk-macos. It can be found in the anthropics/knowledge-work-plugins repository on GitHub, in the file `partner-built/zoom-plugin/skills/meeting-sdk/macos/SKILL.md`.